While writing typed models for a university department's integration with the Claude API, a backend programmer reached the part of the Academy Enrollments reference that defines an actor type. She wondered how many kinds of actor her code would have to tell apart, since the status type nearby splits four ways.

The definition is short:

```
AcademyEnrollmentActor = AcademyEnrollmentUserActor
```

`AcademyEnrollmentActor` has only one listed variant, `AcademyEnrollmentUserActor`. That contrasts with `AcademyEnrollmentStatus`, which can be enrolled, in progress, completed or withdrawn. Both types belong to the reference for Academy Enrollments, where an `AcademyEnrollment` object is one member's record in one Claude Academy course. The programmer therefore wrote a single case for the actor type, matching `AcademyEnrollmentUserActor`, and four cases for the status type.